**Q: I'm new to the TRES Finance plugin for Claude Code. If I ask it to reprice my swaps under ASC 845, will I get to see what it plans to do first, and what does that look like?**

You get a preview before anything changes. The plugin's `tres-asc845-swap-reprice-skill` reprices the inflow legs of swaps (the assets received) to match the outflow legs (the assets surrendered). At its preview step, Claude presents the stdout summary from the orchestrator script `orchestrate_reprice.py`, the plan JSON, or both. The per-transaction table has five columns: TX Identifier, Outflow Total, Inflow Before, Inflow After and Adjustment.

```
TX Identifier | Outflow Total | Inflow Before | Inflow After | Adjustment
--- | --- | --- | --- | ---
0xabc... | $1,234.56 | $1,230.00 | $1,234.56 | +$4.56
0xdef... | $5,678.90 | $5,670.00 | $5,678.90 | +$8.90
```